A tractor dealership's parts assistant may move to a cloud provider's hosted Claude offering. Its TypeScript service browses, inspects, fetches and removes stored manuals, using a snippet from an old tutorial that adds `files-api-2025-04-14` to each request. The lead developer asks what has to change.

First, the platform matters: the Claude Files API is not available on Amazon Bedrock or Google Vertex AI, so these operations can't move to either one.

Second, the header can go. The Files API is out of beta, and with `@anthropic-ai/sdk` 0.119.0 or later, `list`, `retrieveMetadata`, `delete` and `download` are called on `client.files` with no beta header:

```typescript
import Anthropic from "@anthropic-ai/sdk";

const client = new Anthropic();

for await (const f of client.files.list()) console.log(f.id);
const meta = await client.files.retrieveMetadata("file_011CNha8iCJcU1wXNR6q4V8w");
```

If the project has an SDK older than 0.119.0 installed, it needs an upgrade before using this form.